The `claude mcp add` command registers DBHub, a Model Context Protocol (MCP) server for relational databases, with Claude Code. This invocation adds it over the stdio transport under the name `db`:

```bash
claude mcp add --transport stdio db -- npx -y @bytebase/dbhub \
  --dsn "postgresql://readonly:pass@prod.db.com:5432/analytics"
```

The part after `--` runs the `@bytebase/dbhub` package with `npx -y`, and `--dsn` holds the connection string. The string logs in as a read-only user, here called `readonly`, which prevents the queries Claude runs from modifying data.